Dalia runs paid ads for a small supplement brand and keeps her click and conversion tracking in Voluum. She spends her mornings in Claude drafting copy and wonders whether she can check on her campaigns from the same conversation.

She can look for the Voluum plugin in the Claude marketplace, at claude.com/marketplace/plugins/voluum. Voluum is a performance-marketing tracking and analytics platform, and its listing describes the plugin's purpose in one line: "Manage and analyze your Voluum ad-tracking campaigns directly from Claude." The listing page has an "Add to Claude" link, which opens in a new tab. Once Claude is connected to Voluum, Dalia can both analyze her ad-tracking campaigns and manage them from Claude, signing in with her own Voluum OAuth login.